Spikes of HTTP 429 responses from the Zoom REST API suggest that the integration lacks a backoff or queue strategy. Behavior resembling a 404 suggests a mistaken endpoint path or version, or a mistaken resource ID. An invalid token or 401 suggests an expired token, a scope mismatch, or the wrong OAuth flow. This symptom-to-cause mapping is the fast decision tree of the REST API preflight runbook in the partner-built Zoom plugin, kept in Anthropic's knowledge-work-plugins GitHub repository.